**Progressive disclosure in skills**

Progressive disclosure is the design principle by which Claude skills manage context efficiently, using a three-level loading system. As the skill-creator guide in the plugin-dev plugin (anthropics/claude-plugins-official) describes it, level one is the metadata, the skill's name and description of about 100 words, which is always in context. Level two is the SKILL.md body, under 5k words, loaded when the skill triggers. Level three is the bundled resources, loaded as needed by Claude.